**Time to live (TTL) for retained Claude API data**

A time to live (TTL) is the period that stored data is kept before it is purged. For data that Claude API features retain, Anthropic commits to purging on the shortest practical TTL, and it aims to give customers control over how long the data stays. The documentation page of each feature says what that feature holds and, where a specific TTL applies, gives the retention duration.